Seat allocation on a Claude Enterprise plan limits how many people can be provisioned through SCIM, the mechanism that provisions users into the organization. Before rolling out Claude Cowork, Anthropic's product for delegating multi-step knowledge work to Claude, an admin should confirm that the allocation covers every person to be provisioned. The seat count gates provisioning even when the organization is on consumption-based billing. If SCIM attempts to add more users than there are seats, provisioning fails silently and no error is shown.